The `tokenCheck` middleware in the Zoom plugin's S2S (Server-to-Server) OAuth with Redis example has two failure responses. If the result of `getToken()`, the function that requests a Zoom token, includes an `error`, it answers with HTTP 401:

```javascript
return res.status(401).json({
  message: `Authentication failed: ${error.message}`
});
```

If fetching or caching the token throws an exception, it answers with HTTP 500:

```javascript
return res.status(500).json({
  message: 'Token generation failed',
  error: err.message
});
```